**Worked example: one engineer at the Claude Code, Level 2 workshop**

Consider a hypothetical engineer, Priya, who attends Anthropic's Claude Code, Level 2 workshop. Like every participant, she brings one engineering project that she wants to hand off. Her company allows her to work in her own repo, so she does. A participant whose company does not allow that uses Anthropic's practice repo instead, and needs no company code.

Priya starts with a goal. Claude Code interviews her and turns that goal into a spec, which it breaks into pieces. Each piece has acceptance criteria, the conditions under which it counts as finished.

To split the work, she runs the pieces in parallel using Claude Code's subagents. Afterward she brings them back together.

Her attention then moves from her own changes to the repo as a whole. She writes a file named REVIEW.md and sets up automated code review in GitHub. The purpose is that every pull request gets reviewed, including the ones that other people open.

Finally, she puts recurring work on a schedule. In the setup that the workshop teaches, Claude Code triages new issues overnight, and for the small issues it opens draft pull requests. That work is waiting for Priya when she logs on.